**Q: My refactoring jobs run for ages, and I'm worn out from clicking approve. Is there a way to go hands-off in Claude Code that still has some checking?**

The `auto` permission mode fits this need. It is best for long tasks and for reducing prompt fatigue. On your computer it runs everything without asking, with background safety checks: a classifier model reviews actions instead of you.

```bash
claude --permission-mode auto
```

Auto mode requires a supported model, and your organization can turn it off. Some actions skip the classifier's review, and certain actions are auto-approved by no mode at all, such as the built-in `AskUserQuestion` tool. No isolation is required for auto mode, though a sandbox or container adds defense in depth.